Last quarter Helen's team began running several Claude Code instances per person, and her director now wants numbers showing whether it helped. She needs to know what to count and where the data lives.

Anthropic's AI-native SDLC playbook (August 2026) names measures for its play on parallel sessions and subagents. Its leading indicators are the number of concurrent sessions per engineer while review quality holds, counted from the OpenTelemetry export, and the share of the day spent steering rather than waiting. The condition on the first matters, because the playbook puts the ceiling on sessions at what one person can review properly.

The lagging indicator is changes merged per engineer per week. The playbook says to read it alongside the rework rate, as determined from the pull request (PR) history. Helen's report would therefore show merges and rework together.